Before Anthropic can write or read data protected by your own key, it needs a data key wrapped or unwrapped, and that work happens in your cloud. Anthropic sends the request to your key management service and receives the result. The cost of every such round trip is a possible small delay on storage reads and writes. This dependency is part of how customer-managed encryption keys (CMEK) operate.